# How to list only the tool activity of a Claude Managed Agents session

This procedure uses the Python SDK with Claude Managed Agents, which is in beta under the `managed-agents-2026-04-01` header. It assumes a `client` and an existing `session`, the resource that keeps the agent's conversation history as a series of events.

**Step 1: Look at everything first.** Calling the list method with only the session ID retrieves the full event history. Loop over `events.data` and print each event's `type` and `processed_at` to see which kinds of events the session contains.

```python
events = client.beta.sessions.events.list(session.id)
for event in events.data:
    print(f"[{event.type}] {event.processed_at}")
```

**Step 2: Pick the event types you need.** Type strings follow a `{domain}.{action}` pattern. For tool activity, this example uses `agent.tool_use` and `agent.tool_result`.

**Step 3: Pass them as a filter.** Add the `types` argument, and the API returns only matching events.

```python
events = client.beta.sessions.events.list(
    session.id,
    types=["agent.tool_use", "agent.tool_result"],
)
for event in events.data:
    print(f"[{event.type}] {event.processed_at}")
```

**Step 4: Translate the filter name when you change tools.** The same filter is spelled differently in each interface:

| Interface | Filter name |
|---|---|
| Python SDK | `types` |
| curl | `types[]` |
| CLI | `--type` |
| C# SDK | `Types` |
| Go SDK | `Types` |

Watch the CLI form in particular, because it is singular while the others are plural. The curl form includes the square brackets as part of the name.